An object whose `type` is `"project_tag_value"` represents one value on a project tag key's list in the Claude Admin API for project tags, a beta for eligible Claude Enterprise organizations. In the sample `200` response below, it also carries `value`, `project_tag_key_id`, and the timestamps `created_at` and `archived_at`:

```json
{
  "data": [
    {
      "archived_at": "2019-12-27T18:11:19.117Z",
      "created_at": "2019-12-27T18:11:19.117Z",
      "project_tag_key_id": "project_tag_key_id",
      "type": "project_tag_value",
      "value": "value"
    }
  ],
  "next_page": "next_page"
}
```

Objects of this shape fill the `data` array that List Project Tag Values returns.